**Q: My manager wants us on "the Mythos one" because it sounds like the top tier. We're an ordinary API customer. Which model ID do I type?**

Most likely `claude-fable-5`. Anthropic launched two models on June 9, 2026, for different audiences. Claude Fable 5 (`claude-fable-5`) was introduced as its most capable model open to all customers. Claude Mythos 5 (`claude-mythos-5`) launched the same day for Project Glasswing participants, so it wasn't the choice for an organization outside that project.

One condition came with Claude Fable 5: it required 30-day data retention and was not available under zero data retention. Mention that to your manager along with the model ID.